**Tracing yesterday's spawn requests in orchestrator logs**

Mei, the on-call engineer at a game studio, is asked why a session got a new runner overnight. She searches the logs for its `session_...` ID, which is the wrong key.

In a Claude Code self-hosted environment (public beta on Team and Enterprise plans), the orchestrator runs a `spawn-runner` hook per spawn request and logs the outcome. Search the log of every orchestrator replica for `session=` and the session's `CLAUDE_RUNNER_SESSION_UUID`:

```bash
grep 'session=' <orchestrator-log> | grep '<session-uuid>'
```

Two kinds of line carry the answer. `[runner:orchestrator] ok session=` means the hook exited 0. `[runner:orchestrator] nack session=` means the orchestrator is reporting a failed spawn request to Anthropic. Both show the value of `CLAUDE_RUNNER_SPAWN_REASON` after `reason=`, or `reason=-` if it was unset. The spawn reason requires Claude Code v2.1.318 or later on the orchestrator.